Every time Tomasz, a sales operations lead, asks Claude for a slide deck, he pastes the company's hex colors, font names, and logo rules into the prompt. When he forgets a line, the deck comes back off-brand.

A design system in Claude Desktop on third-party (3P) replaces that pasted block. It is a folder of plain files that holds a brand's colors, type, logos, and rules, and Claude uses it when it creates designs and slide decks.

Tomasz needs Claude Desktop 5.11492.0 or later. His organization must have **Artifacts** turned on, along with **Design**, **Slides**, or both. Versions before 6.6395.0 are stricter, because **Design** must be on there. If his company enabled only **Slides** and his app is older than 6.6395.0, he needs either an update or an administrator to turn on **Design**.